Planning what a Claude Managed Agents (beta) session needs starts with one question: which resources must be present at creation? A memory store must, because `memory_store` resources attach at session-create time only. A file or a GitHub repository can wait until the session exists, unless the environment is self-hosted, where `file` and `github_repository` are rejected. The later attachment is handled by AddResource, `POST /v1/sessions/{session_id}/resources`.